**`output_config.effort` when migrating to Claude Sonnet 5.6**

The `output_config.effort` parameter sets the effort level of a Messages API request. Java and PHP spell it `outputConfig.effort`, and C# and Go spell it `OutputConfig.Effort`. On Claude Sonnet 5.6, start at `medium`, the default, or at `low` if the code previously ran without thinking:

```json
{
  "model": "claude-sonnet-5-6",
  "output_config": { "effort": "medium" }
}
```

From there, test several levels and compare quality and cost on the application's own tasks. A given level might not produce the same amount of thinking as it did on other models.